`mcpServers` is the argument of `$client->beta->agents->create()` where a Managed Agents agent declares an MCP server, using `BetaManagedAgentsURLMCPServerParams`. The `tools` array also needs a `BetaManagedAgentsMCPToolsetParams` entry whose `mcpServerName` matches the server's `name`. Both beta classes are in `Anthropic\Beta\Agents`. The code needs Claude PHP SDK 1.0.0 or later, since earlier versions require a `type:` argument on most `::with()` calls.

```php
use Anthropic\Beta\Agents\BetaManagedAgentsMCPToolsetParams;
use Anthropic\Beta\Agents\BetaManagedAgentsURLMCPServerParams;

$agent = $client->beta->agents->create(
    name: 'GitHub Assistant',
    model: 'claude-opus-5-6',
    mcpServers: [
        BetaManagedAgentsURLMCPServerParams::with(
            name: 'github',
            url: 'https://api.githubcopilot.com/mcp/',
        ),
    ],
    tools: [
        BetaManagedAgentsMCPToolsetParams::with(mcpServerName: 'github'),
    ],
);
```